A medical device company's counsel notices that an asserted patent claim opens with words describing what the device is for, and her company's product is used for something else. She wonders whether those opening words count. They form the claim's preamble, and the `/claim-chart` skill in Anthropic's claude-for-legal repository treats whether a preamble is limiting as a question of claim construction. For that point it cites *Catalina Marketing Int'l, Inc. v. Coolsavings.com, Inc.*, 289 F.3d 801 (Fed. Cir. 2002).

While parsing the claim, Claude is told to note whether the preamble is limiting and to attach this flag unless the construction order resolves the matter:

`preamble-limiting: unresolved`

If no construction order in her case settles the question, the flag stays on the chart for her review.